Enterprise Frontier Safeguards (EFS) offered on Claude Platform on AWS or Claude Models on Google Cloud (Anthropic managed) differs in four areas beyond the opening setup steps:

- EFS for your own team in an internal organization
- One user profile for a whole application
- A customer's own bucket and key
- Getting the eligibility list

The Anthropic account team handles the first three. The eligibility list is downloaded by API from an approved Claude Platform organization that has accepted the EFS terms, or sent by the team.